# Questions about attribute values in Claude Code subagent and survey events

These answers concern two Claude Code OpenTelemetry events: `claude_code.subagent_completed`, logged when a subagent returns its result, and `claude_code.feedback_survey`, logged when a session quality survey is shown or answered.

**Why does `agent_type` say `"custom"` instead of my agent's name?**
Only built-in agents and agents supplied by official-marketplace plugins are reported by name. Claude Code substitutes `"custom"` for the rest unless `OTEL_LOG_TOOL_DETAILS=1` is set.

**Can I still tell where a `"custom"` agent was defined?**
Yes, through `agent.source`. For a custom agent it names the settings source that defined it, for example `userSettings` or `projectSettings`. Its other values are `built-in` and `plugin`.

**Does `total_tool_uses` cover the whole run?**
It does. The count spans every tool call the subagent made from start to finish, with `SubagentHandback` left out.

**How do I compare background subagents with the others?**
Split on `is_async`, which indicates whether the subagent ran in the background, and compare `duration_ms`, the run time in milliseconds. Splitting on `is_built_in` separates built-in agent types from all others in the same way.

**What does `survey_type` `"session"` refer to?**
That attribute identifies which survey produced a `feedback_survey` event, and `"session"` stands for the "How is Claude doing?" rating prompt.

**Where is the user's rating?**
Look in `response` on events whose `event_type` is `responded`. It contains the selection that the user made.